**Setting properties in braces: a .NET agent that hands work to another system**

A job dispatched to another system may not return for minutes, and Claude can keep working in the meantime if the application answers the call right away as unfinished. The Messages API names this async tools. In the Claude C# SDK, each setting is a property assigned in an initializer. The wait tool then goes into the `List<ToolUnion>`, and the status property belongs to `ToolResultBlockParam`, which can't also carry `is_error`.

```csharp
Status = ToolResultBlockParamStatus.Running
new WaitTool20261101 { MaxWaitSeconds = 600 }
AnthropicClient client = new() { MaxRetries = 10 };
```